During testing of a remote home-inspection app, Wei notices that the code reacting to things happening in a video call behaves unevenly, and he can't see a pattern. The app uses the Zoom Video SDK in React Native and spreads its call features over several screens.

The Zoom plugin for Claude, in the GitHub repository anthropics/knowledge-work-plugins, treats this in its React Native troubleshooting guide as event callbacks that appear inconsistent. Its advice is about listeners, the code registered to receive those events, and it has three parts:

- Register listeners before joining, where possible.
- Avoid duplicate listeners in multiple screens.
- Make sure that cleanup or unsubscribing happens on unmount.

For Wei, this means moving registration ahead of the join where he can, checking whether two screens register the same listener, and confirming that each screen removes its listeners when it unmounts.